**Letting the internal Ingress reach gateway pods on port `8080`**

Traffic headed for Claude apps gateway pods on GKE must be able to arrive at port `8080`, where the gateway listens in the Google Cloud example configuration. With an internal GKE Ingress of class `gce-internal` as the front end, two network resources make that possible, and you create them yourself by following Google's internal Ingress guide. One is a firewall rule that opens `8080` on the pods. The other is the address range that this rule names as its origin: a proxy-only subnet, placed on the VPC in the deployment's region.